No setup beyond installation is required to have Claude instructed, in every session, to teach interactively and leave key parts of the code for the user to write. The mechanism is a SessionStart hook, which injects extra context each time a session starts. Anthropic's learning-output-style plugin is built on this hook, and it switches on automatically once it has been installed.